How does a developer send `ant` CLI traffic to a host other than the usual one? Kwame faces this on a weather-alert service, where his team routes outgoing API calls through its own gateway.

The `ant` CLI, Claude Platform's command-line tool, gives him two ways to point at a different API host: the `ANTHROPIC_BASE_URL` environment variable or the `--base-url` flag.

```bash
export ANTHROPIC_BASE_URL=https://gateway.example.com
ant models list

# Or on the command itself:
ant models list --base-url https://gateway.example.com
```

One exception matters if he uses profiles, the named slots where `ant` stores sign-ins. With the latest version of `ant`, a command that passes `--profile` ignores `ANTHROPIC_BASE_URL`, unless a key or token is piped to the command. To reach the gateway in that case, Kwame passes `--base-url` alongside `--profile`, or he sets the profile's `base_url`.